To avoid registering inactive accounts, the developer of a résumé-writing service planned a lazy approach: register a customer with Anthropic at the moment they click "Draft my résumé", then call Claude a moment later. The service runs on Claude Models on Google Cloud (Google managed).

The registration here is a user profile, whose ID attributes requests to one end customer. The lazy timing is a poor fit for this platform. Profiles for it are created in an organization elsewhere, on the Claude API or on Claude Platform on AWS, and a new one can take a minute or more to reach Claude Models on Google Cloud (Google managed).

The fix is to move creation into the signup flow. Create the user profile when the end customer signs up, keep the ID with their account, and send it in the `anthropic-user-profile-id` header when their first request comes.